**Q: How do I set up a "Cost Code" category for our Claude projects? I can rename it if finance objects, yes?**

You can't rename it, so agree on the name first. With project tags (beta, Claude Enterprise plans), an Owner creates the category like this:

1. Click "Create tag."
2. Enter a lowercase name with no spaces, such as `cost_code`.
3. Under Allowed values, choose "Predefined values only" (users pick from a list you supply) or "Any value" (users enter their own).
4. Optionally turn on "Required" so users must set a value on new projects. This applies only to new projects created on the web.
5. Click "Continue."

Every user in your organization can see tag names and values, so keep sensitive information out of them.